**What PR Steward does in a repository**

PR Steward, a Claude feature for GitHub pull requests, changes code in the repositories where it is turned on. It pushes commits to pull requests to address review feedback. It also attempts to fix failing checks and to resolve merge conflicts. Whether PR Steward starts by itself or waits until someone asks for it depends on a setting that is chosen separately for each repository.